`k12-lesson-plan-creation`, a skill in Anthropic's k12-teacher-skills repository, loads a science reference file that lays out a grades 3–5 lesson in six phases. They run in this order: Launch Phenomenon (5–10 min), Investigation (15–20 min), Sensemaking Discussion (10–15 min), Claim-Evidence-Reasoning Writing (10 min), Model Update (5 min) and Exit Ticket (3–5 min). The file titles this grade band "Written Claim-Evidence-Reasoning Begins, Mechanistic Models."